Credentials embedded in a forward proxy's address would be saved in the pod spec and in the Helm history of a Claude Enterprise MCP tunnel install. Keep them out, and for a proxy that requires authentication, prefer a rule that admits the tunnel stack without it. The plain address then goes in two places in `values.yaml`, `setup.extraEnv` and `tunnel.client.extraEnv`, with the same entry in both:

```yaml
- {name: HTTPS_PROXY, value: "http://proxy.example.corp:3128"}
```